`ZoomVideoSDKErrors` is the set of error codes in the Zoom Video SDK for Windows, and the Zoom plugin's "Common Issues" guide explains its first four values as follows. Code 0, Success, means the operation succeeded. Code 1, Wrong_Usage, means an API was called incorrectly, and the solution is to check the API documentation. Code 2, Internal_Error, is an SDK internal error that often means video is not ready yet. Code 3, Uninitialize, means the SDK was not initialized, so `initialize()` must be called first.